Marta leads an engineering group at a logistics firm and reviews each proposal for a new agent capability. The write-ups reach her in different shapes, and she wants a fixed list of questions that every author answers.

Anthropic's single-agent-loop-kit provides such a list in its tool spec template, `skill/templates/tool_spec.md`, which is filled in before a tool's code is written. Its fields, in order, are:

1. What the user wants when the tool gets called.
2. The description the agent sees.
3. Inputs, in a table of name, type and notes.
4. The APIs it wraps, in call order.
5. Preconditions checked inside the tool, each with the message returned when it fails.
6. Returns.
7. Whether it changes something, yes or no.
8. What it replaces.

Marta can check a proposal against these eight fields and send it back when one of them is blank.